# How to create a Claude Enterprise group that members can find and share with

New groups on a Claude Enterprise plan show up only on admin surfaces by default. These steps build a group in Organization settings > Groups and open it to members.

1. Click "Add group."
2. Type a Group name.
3. Add a Display name if you want friendlier wording on in-product surfaces such as the project sharing picker. A blank Display name means the group name is used.
4. Choose any custom roles to assign. This step is optional.
5. Fill in Visibility settings, which are also optional:
   - **Discover this group** lets members find it by name. Its members, spend limits, and role assignments stay hidden.
   - **Share resources with this group** lets members share projects, skills, and plugins with it.
   - **See group members** shows who belongs, by name and email address.

   Each setting goes to Group members or to Everyone in the organization. With both boxes unchecked, the setting is off.
6. Search for members and add them, or click "Add all members" to include the whole organization.
7. Click "Add group."

Check the result in the Visibility column of the groups list, and allow a few minutes for new visibility settings to appear in-app. Owners, Primary Owners, and custom roles with Identity & Access access see every group whatever these settings say.

To make changes later, click the group in the list. Its edit form covers the name, display name, custom roles, visibility, and members, although groups synced through SCIM can't be renamed in Claude and have their members managed in the identity provider. For several groups at once, tick their checkboxes and click the "Edit settings" button that appears.